The dcf-model skill in Anthropic's financial-services repository lays out the main DCF (discounted cash flow) sheet of its Excel model in six numbered sections. Section 1 is the Header, Section 2 is Market Data, Section 3 is DCF Scenario Assumptions, Section 4 is Historical & Projected Financials, Section 5 is the Free Cash Flow Build, and Section 6 is Discounting & Valuation.